A consultant is clearing out a client briefing that Claude built for a meeting last week. The content is obsolete, but the structure worked unusually well, and he would hate to rebuild it from scratch.

The Claude Code team's advice, in Kevin Martin's December 16, 2026 claude.com article, is to save the prompt or layout before discarding an ephemeral artifact, meaning something Claude made for a short-lived purpose. Several of the team's artifacts had a limited shelf life but contained parts it kept to reuse. An engineer who had Claude put every design decision on one artifact kept the format as a skill to rerun. A user researcher's artifact for exploring free-text survey answers started as a snapshot, and the next day its topic list and filters moved into the team's permanent research tool.

Before letting the briefing go, the consultant checks whether its prompt or layout is worth keeping.